Length changes how a document should be summarized with Claude, particularly once the text runs past typical token limits. Such inputs call for advanced strategies that are effective for the material, and trying different ways of chunking the text (dividing it into parts) is one suggested route to better results. The recommendation to give long documents these advanced strategies is best practice number four in "Summarization with Claude", published in the Claude Cookbook in August 2024.